**I assume a small company like Lex chose Claude purely on price. Was there anything else to it?**

Price was only part of it. Anthropic's case study says the decision by Lex, an AI-powered writing platform, was also based on qualitative improvements in user experience. Founder Nathan Baschez explained: "We focus on how the advice impacts users emotionally. It's like casting the right actor - Claude's 'voice' matched the brand and user experience we wanted to create." In his account, the way feedback sounded to a writer counted in the selection. The case study lists tone, cost and quality of output together as the reasons Lex made Claude its primary AI model.